`Commit the lockfile` is the final step of the example GitHub Actions job for `ant apply`, the `ant` CLI command that manages Claude API resources from files. It runs regardless of earlier failures, exits early if `claude-lock.json` is unchanged, and otherwise commits as `github-actions[bot]`. The rebase handles `main` advancing during the apply, which would cause a plain push to be rejected.

```yaml
- name: Commit the lockfile
  if: always()
  run: |
    git diff --quiet claude-lock.json && exit 0
    git config user.name "github-actions[bot]"
    git config user.email "github-actions[bot]@users.noreply.github.com"
    git commit -am "Update claude-lock.json [skip ci]"
    git pull --rebase
    git push
```